**`BetaManagedAgentsTextBlock::Type::TEXT` in Claude Ruby SDK v2**

`Anthropic::Beta::Sessions::BetaManagedAgentsTextBlock::Type::TEXT` was the only constant of an enum for a required field. Ruby SDK v2 (Claude API version `2026-10-21`) removes enum constants like it, nearly all of them the `type` of a Managed Agents class under `Anthropic::Beta`. Replace each removed constant with its symbol, for example when checking an event:

```ruby
event.type == :"agent.message"
```

An optional field keeps its enum, as the `type` of `Anthropic::Beta::BetaManagedAgentsGlobToolConfigParams` does.